**Troubleshooting guide: errors when managing TRES Finance settings**

The tres-settings-management skill in the TRES Finance plugin for Claude Code reads and writes organization and platform settings through the TRES MCP GraphQL API. Its error table pairs each failure with a meaning and a fix. The questions below sort four of those failures by symptom.

**Did the call return 403 or "Permission denied"?** The skill attributes this to the user lacking the `admin:*` permission. The way forward is to contact the organization's admin, who can grant access.

**Does the message contain "does not exist for organization"?** The internal account ID, which is the `id` that identifies a wallet in platform settings, was not found in this org. Verify the wallet address, then resolve it again. The lookup from address to ID uses this query:

```graphql
internalAccount(identifier: "0x...")
```

**Was an enum value rejected as invalid?** A setting was given a wrong value. The skill's resolution is to call `introspect`, the MCP tool for discovering fields and their types, on the enum type and show the valid options.

**Is it a DateTime parse error?** The date was written in the wrong format. Values must follow ISO 8601 and carry a timezone, as in this example:

```
"2025-01-01T00:00:00+00:00"
```

Of these four, three fixes involve correcting an input: the wallet ID, the enum value or the date string. The permission error is the one whose fix depends on another person, the org admin.